**Controlling desktop extensions after Claude Desktop v2.37337.1**

Unsigned extensions loaded, and extensions were allowed on standard deployments but off on third-party deployments, for any Claude Desktop v2.37337.1 (2026-10-13) configuration that still relied on the former key names. No deprecation notice flagged this. Allowing extensions is set with `isDesktopExtensionEnabled`, which replaced `isDxtEnabled`. Requiring a signature is set with `isDesktopExtensionSignatureRequired`, which replaced `isDxtSignatureRequired`. The app treated both former names as unrecognized.